**Old tutorial uses `client.beta.files` everywhere. Still the right default?**

*Python SDK. I just need ordinary uploads and downloads with Claude.*

No. The Files API is out of beta and needs no beta header, so regular calls go through the stable namespace, which is `client.files` in Python:

```python
file_content = client.files.download(file_id)
```

Each Anthropic SDK exposes the Files API in two namespaces. The beta one, `client.beta.files` in Python, is for Files features that are still in beta, and you pass the feature's beta name when you call it (in Python, through `betas`). One example is `scope_id`, which limits a file list to one session's files under a Managed Agents beta header. Before Python 1.2.0, the beta namespace also sends `files-api-2025-04-14` even when you pass no beta names.